`costAnalytics.list` is the permission that `/v1/organizations/analytics/cost` requires on Claude Models on Google Cloud (Anthropic managed). The other endpoint of the beta Usage and Cost Analytics API, `/v1/organizations/analytics/usage`, has its own permission, `usageAnalytics.list`. Both calls go to the platform's organization-level base URL with Google Cloud credentials; Admin API keys don't work there. `roles/claude.admin` is the only predefined role that grants these permissions.